**I'm writing a test that asserts the exact event order of an advisor consultation. What should the fixture contain?**

For Claude Managed Agents (beta), a consultation with the advisor, the model the primary thread asks for guidance, typically produces five events:

1. `session.thread_created`
2. `session.thread_status_running`
3. `agent.thread_message_received`, carrying the advice
4. `session.thread_status_idle` with `stop_reason: end_turn`
5. `session.thread_status_terminated`

Use that list as a fixture, but avoid asserting the exact order against live sessions. The sequence is typical rather than guaranteed: the advice event may come after the advisor thread's idle and terminated events. A second fixture with the advice arriving last would cover that case.